**How to survey a template before filling it in: the 3-statement-model skill**

The 3-statement-model skill belongs to the model-builder plugin in Anthropic's anthropics/financial-services GitHub repository. It guides Claude in completing templates that link an Income Statement, Balance Sheet and Cash Flow Statement. Before populating anything, Claude is told to study the existing layout so that data goes in the correct locations and formulas remain intact.

1. **Read down the rows.** Locate the model title at the top of each tab and identify the section headers. Find the units row, which indicates $ millions, %, x and so on. Note the column headers that distinguish Actuals from Estimates, and confirm the period labels. Tell input cells from formula cells, which typically differ by font color.
2. **Read across the columns.** Confirm that line item labels sit in the leftmost column and that historical years come before projection years. Note the visual border between historical and projected periods, and check that column order is consistent across all tabs.
3. **Check the time span.** Templates typically project 5 years forward from the last historical year. Verify that historical (A) and projected (E) columns are clearly separated and use fiscal year notation, for example FY2024A and FY2025E.
4. **Review the named ranges.** Templates often use them for key inputs and outputs, and Excel lists them under Formulas → Name Manager. Common ones are revenue growth rates, cost percentages, key outputs (Net Income, EBITDA, Total Debt, Cash) and the scenario selector cell. Do this review before entering data, then enter inputs in cells that feed into those ranges.